Editing a quarterly magazine means Lucía tracks dozens of articles as tasks inside Asana projects. She asks a colleague whether Claude, once linked to Asana, has tools only for looking things up or also for changing a task. The tool list for the Asana connector in the Claude marketplace answers her. For projects it names `get_project` and `get_projects`. For tasks it names `get_task`, `get_tasks` and `update_task`. Both projects and tasks therefore have a singular and a plural `get_` tool, and tasks have an update tool as well. This fits the listing's description of the connector, which says it gives access to Asana's Work Graph from Claude to search, create, update, and track tasks, projects, and goals.